**Q: Tool results in Claude Managed Agents: do they line up behind earlier events the way chat messages do?**

No. `user.tool_result` and `user.custom_tool_result` skip the queued phase, and so does `user.define_outcome`. The server processes these three event types on receipt and echoes them back on the session stream with `processed_at`, the ISO 8601 time at which an event finished processing, already filled in.

That differs from `user.message` and `user.interrupt`, which have `processed_at: null` while they are queued behind earlier events and get a timestamp later. If your client tracks what it sent, expect no `null` sighting for the three types above.